**Which MCP Registry publishing command fits which task**

Each job in publishing a Model Context Protocol (MCP) server to the MCP Registry, a preview service, maps to one of six commands in the `mcp-publisher` CLI. A starter template for `server.json`, the server's metadata file, comes from `init`. Checking that file without publishing it is the work of `validate`. Authenticating uses `login`, and clearing the saved authentication uses `logout`. Sending `server.json` to the Registry is done with `publish`. Updating the status of a server version is handled by `status`.